**Worked Example: Reciprocal Rank Fusion by Hand**

Reciprocal Rank Fusion (RRF) merges ranked lists from search methods that score results in different ways, such as vector search and BM25 keyword search in a hybrid RAG (retrieval-augmented generation) pipeline. It uses each result's rank position instead of its raw score. The formula is:

```
RRF_score(d) = Σ(1 / (k + rank_i(d)))
```

Here `d` is a document or text chunk, `rank_i(d)` is its rank in the i-th search result, and `k` is a constant. The typical value of `k` is 60. This example, from the Claude Academy course on Claude with Google Cloud's Vertex AI, sets `k` to 1 so the results are clearer.

**Step 1: List the rankings.** Vector search returns sections 2, 7, 6. BM25 returns sections 6, 2, 7.

**Step 2: Record both ranks and add one term per search.**

| Chunk | Vector rank | BM25 rank | Calculation | Score |
|---|---|---|---|---|
| Section 2 | 1 | 2 | 1/(1+1) + 1/(1+2) | 0.833 |
| Section 7 | 2 | 3 | 1/(1+2) + 1/(1+3) | 0.583 |
| Section 6 | 3 | 1 | 1/(1+3) + 1/(1+1) | 0.75 |

**Step 3: Sort from highest to lowest.** A higher RRF score marks a more relevant chunk, so the final order is Section 2, Section 6, Section 7.

Section 2 wins because it placed well in both searches. Section 6 had mixed results, last in one list and first in the other. Section 7 ranked lower overall.

The example uses two lists, but RRF works with any number of search indexes. A third index would contribute a third term to the sum.